Only the firmware group at a drone manufacturer may use the company's own build machines for Claude's sessions. A developer adds that pool's `ccpool_` ID to a script so that a new firmware channel in Slack runs there, and the update returns `400` with `runner_pool_restricted`.

Claude Tag calls this a restricted pool: a self-hosted runner pool that only some members may use. The Claude Tag API (beta, Claude Enterprise organizations only) selects where sessions run through `environment_id`, but it refuses two kinds of request with that error. One puts a channel or workspace on a restricted pool. The other changes or clears the environment of a channel or workspace that is already on one.

An organization owner makes both moves, onto and off the pool, in claude.ai at **Organization settings > Claude Tag**. The developer removes the step from the script and asks an owner.